**Context editing vs. compaction on the Claude API: what does each do, and should I enable them on every agent?**

Both manage the context lifecycle, meaning what a conversation keeps as it grows. Context editing clears tool results that have gone stale. Automatic compaction, governed by its threshold, prevents a long agent loop from carrying its entire history into each later request.

Enabling them everywhere isn't a sure saving, because they pay off only when a session runs long enough to need them. Anthropic saw this on an earlier Claude model without preserved thinking. On a 20-issue triage run, these levers saved little or nothing, and context editing raised the cost. Compaction did save money on a longer version of the job.